To find out whether one particular Slack channel is set up for Claude Tag, starting from its Slack identifiers, a caller can use the listing endpoint of the Claude API. An empty `data` means the channel is not set up; otherwise `data` contains the channel. The `limit` and `page` parameters have no effect on such a lookup. It is made by adding `slack_channel_id` to the beta List Slack Channels request, GET `/v1/organizations/claude_tag/slack_channels`.